**Pointing a gateway upstream at a different endpoint**

To make a Bedrock, Vertex or Foundry upstream of the Claude apps gateway use another endpoint, the address has to be configured on that upstream. Environment variables matching `ANTHROPIC_*_BASE_URL` in the gateway's environment will not do it, because Claude Code 2.1.321 changed these upstreams to disregard them. The field to set on the upstream is `base_url`.